**Receiving a response event by event in Ruby**

A Ruby program that wants to handle a Claude response as a series of events, and also end up with an assembled message, needs an object that does both. The Anthropic Ruby SDK provides one: an `Enumerable` that emits events and accumulates messages as it goes. Its class is `MessageStream`, and you obtain one by calling `client.messages.stream` on your client.

```ruby
stream = client.messages.stream(
  model: :"claude-sonnet-5-6",
  max_tokens: 1024,
  messages: [{role: :user, content: "Name three rivers."}]
)
# stream is a MessageStream
```